A nonprofit's grant-application helper is headed for Google Cloud, and the developer hasn't yet been told which of the two Claude offerings there the organization will use. She wonders whether she must prepare two sets of model names.

That depends on the model's generation. For the Claude 4.6 generation and later, Claude Models on Google Cloud (Anthropic managed) and Claude Models on Google Cloud (Google managed) both use the Claude API format, so `claude-opus-4-8` is written the same way on each.

The two diverge only for models before 4.6, whose IDs include a snapshot date. The Google managed offering uses `claude-{name}-{major}-{minor}@{YYYYMMDD}`, while the Anthropic managed one follows the Claude API. For Claude Haiku 4.5 that gives:

```text
Anthropic managed:  claude-haiku-4-5-20251001
Google managed:     claude-haiku-4-5@20251001
```

She needs a second spelling only for the pre-4.6 models in her configuration.